**`file_not_downloadable` (Claude API, Download File)**

`file_not_downloadable` is an error code that the Claude API's Download File endpoint, `GET /v1/files/{file_id}/content`, returns with HTTP status 400. It means the requested file has `downloadable: false`. The rule behind it is that only files generated by a tool, for example the code execution tool, can be downloaded. The code arrives as the value of `error.details.error_code` in the response body.